**Which cluster-side fault most often blocks a WIF exchange?**

Keys that do not match are the usual culprit when a self-managed Kubernetes cluster is responsible for a failed Workload Identity Federation (WIF) exchange with the Claude API. With pasted keys, the operator must keep the federation issuer current: once the cluster rotates its service account signing key, exchanges fail with a signature error until the new set is pushed. The repair for such an `inline` issuer is to run `kubectl get --raw /openid/v1/jwks` once more and update the issuer with the result. The fault is called a JWKS key mismatch.